Blast Radius, a Claude Code mod that waits for a person to approve a risky command, works around a time limit on hooks. According to its README, a hook has a 10-second budget for its own code, far too short to wait for a person, but time spent inside a `$` call doesn't count toward it. The mod therefore holds the tool call with a loop that waits on this call until a button's `onPress` sets the decision:

```js
$.process.run(["sleep", "0.25"])
```